An escape-room company's hint generator, written in Python, has its Claude credential typed as a string at the top of the main file. The developer wants it gone before the first commit, and the production host keeps its secrets in a vault.

The Claude Python SDK accepts a Developer API key in two ways, and neither requires the secret in code. Created with no arguments, the client reads the `ANTHROPIC_API_KEY` environment variable. Given `api_key`, it uses a key that the program loaded from a secrets manager.

```python
client = Anthropic()  # reads ANTHROPIC_API_KEY

# Or, with a key loaded from a secrets manager:
client = Anthropic(api_key=key_from_your_secrets_manager)
```

The second form fits the vault. Whichever is chosen, the key stays out of source control, out of client-side code such as the players' tablet app, and out of prompts.